"So what happens to a tenant's message after Claude answers it?" a product manager asks the developer of an apartment-maintenance request bot. The company has an arrangement with Anthropic that neither of them negotiated, and the developer wants to answer accurately.

The arrangement is legacy zero data retention (Legacy ZDR) on the Claude API. Under it, Anthropic does not store customer prompts or responses at rest after the API response is returned. There are two exceptions: storage needed to comply with law, and storage needed to combat misuse. An accurate answer therefore names both the timing and the exceptions.

For the details of what Anthropic still retains under a ZDR agreement, the developer can point the manager to Anthropic's zero data retention article at https://privacy.claude.com/en/articles/8956058-i-have-a-zero-data-retention-agreement-with-anthropic-what-products-does-it-apply-to.